An Admin who wants to look at every join request before a person becomes a member of a Claude Console organization can have requests sent for review one by one. People stay outside the organization until approval is given, and while they wait for an approval or denial they may carry on with a personal account. The setting is "Require admin approval," chosen under New member approval on the Security page. It belongs to organization discovery, which lets people find the organization at sign-up and doesn't apply to organizations using single sign-on (SSO).